**Two connector messages a user can often clear alone**

Rafael, a game developer, hits two messages in Claude Desktop on 3P (third-party) while using a plugin's bug-tracker connector, which is a remote MCP server the plugin declares.

In a chat he sees "Claude can't access `<server-name>`.", with the tracker's name filled in. The thing to check is whether he has signed in. He goes to **Plugins**, selects the plugin, finds the server's row under **Connectors**, clicks the row's button, such as **Check status**, and then clicks **Connect**.

Later, in **Code**, which needs its own sign-in, he sees "Open a Code session that loads this connector, then try again". In Code, **Connect** is available only while a local Code session that loads the plugin is running. Rafael starts such a session and tries again.